**Debugging unexpected RAG results**

When a retrieval-augmented generation (RAG) system built with Claude returns results you did not expect, debugging is easier if you know how it chooses chunks. It helps to know that embeddings are scaled to length 1.0, that a similarity score near 1 marks a close match, and that a distance score near 0 does the same. That knowledge also makes vector databases easier to use well. The three concepts are normalization, cosine similarity and cosine distance, the math underlying the RAG process.